**Q: Which meeting events can come over Zoom WebSockets?**

The WebSockets event reference in the partner-built Zoom plugin for Claude lists nine of them. Three concern the scheduled meeting itself: `meeting.created`, `meeting.updated` and `meeting.deleted`. Two mark the beginning and end of a meeting: `meeting.started` and `meeting.ended`. Another two follow people in and out: `meeting.participant_joined` and `meeting.participant_left`. The last pair covers screen sharing: `meeting.sharing_started` and `meeting.sharing_ended`.

Each name is the string that appears in the top-level `event` field of the JSON message. The reference is kept in Anthropic's knowledge-work-plugins GitHub repository, and it treats recording events such as `recording.started` as a separate group.